How does a team find out whether its tool call rules match what actually arrives? Under Inference hooks, a Claude Enterprise feature in which Anthropic asks an organization's AI security server for allow or deny verdicts, the protocol doesn't say which values a given tool carries, and those values can change over time. The evidence is the organization's own traffic. Record the `tool_name` and `tool_info` values from received tool calls, then compare them with the rules on a regular basis rather than once at launch.